**Limiting sign-in attempts per IP address on Claude apps gateway**

Repeated sign-in requests from a single IP address are throttled by Claude apps gateway, which counts them per IP on its device-grant endpoints. An operator planning a large rollout of Claude Code may need to size these limits, and can do so in the gateway's configuration. Changing them has no effect on model traffic, because inference falls outside their reach and only sign-in is covered. The setting that adjusts them is `rate_limits`.